No layoffs, and a customer service team that takes on work it could not do before: this was the outcome an Intercom executive reported for companies that bring in the company's AI support agent. The team "moves up the value chain," in his words, and of the deploying companies he said "they don't do layoffs." The speaker was Fergal Reid, Intercom's VP of AI, quoted in the Claude customer case study on Intercom, and the agent he was describing was Fin, which is powered by Claude.